**Changing tools mid-conversation without missing the prompt cache (Ruby SDK)**

*My scheduling agent runs on the Anthropic Ruby SDK's beta tool runner. A calendar tool should appear only once the user connects a calendar. How do I add it without hurting prompt caching?*

Editing `tools:` mid-conversation misses the prompt cache for everything sent so far. With the `inline-tools-2026-09-15` beta, `#add_tools` and `#remove_tools` send the change as a message instead, and `tools:` stays exactly as first passed. The runner doesn't add the beta for you, so pass it yourself:

```ruby
runner = client.beta.messages.tool_runner(
  model: "claude-sonnet-5-6",
  max_tokens: 1024,
  betas: ["inline-tools-2026-09-15"],
  messages: [{role: "user", content: "Find a slot for a 30 minute call with Sam next week."}],
  tools: [GetTime.new]
)

find_free_slots = FindFreeSlots.new
runner.each_message do |message|
  runner.add_tools(find_free_slots) if calendar.just_connected?
  runner.remove_tools(find_free_slots) if calendar.just_disconnected?
end
```